The daily 15-day re-read uses the same loop as the frequent Security posture read of the Compliance API Activity Feed, with one change: the look-back window is 15 days where the frequent run uses 4 hours. A SIEM (security information and event management) integration runs it once a day. It also reads an activity that becomes queryable as late as 14 days after its `created_at`. Whenever one of these re-reads completes, record the time at which it started.